# Comparison: ways to start, repeat, and leave work in Claude Code

Claude Code 2.1.71 (March 7, 2026) and 2.1.72 (March 10, 2026) added several mechanisms for launching or ending a piece of work. Some are typed by a person, one is opened as a URI, and others are tools.

**Typed once: `/plan` with a description.** Version 2.1.72 gave `/plan` an optional argument. Entering `/plan fix the auth bug` put the session in plan mode and started right away.

**Typed once, run repeatedly: `/loop`.** Added in 2.1.71, it runs a prompt or a slash command on a recurring interval, for example `/loop 5m check the deploy`. Cron scheduling tools for recurring prompts within a session shipped in the same release. Version 2.1.72 followed with the `CLAUDE_CODE_DISABLE_CRON` environment variable, which immediately stops scheduled cron jobs mid-session.

**Opened programmatically: the VS Code URI handler.** For VS Code, 2.1.72 added this handler:

```
vscode://anthropic.claude-code/open
```

It opens a new Claude Code tab. Two query parameters, `prompt` and `session`, are accepted, and both are optional.

**Chosen per agent call: the `model` parameter.** The Agent tool regained its `model` parameter in 2.1.72, which restored per-invocation model overrides.

**Used to leave: `ExitWorktree`.** This tool, new in 2.1.72, leaves a session entered through `EnterWorktree`.

A script that needs a new tab in VS Code fits the URI handler, while a periodic check inside an existing session fits `/loop`.